**I want my deploy script to switch off our Claude organization's IP allowlist during a migration and switch it back on afterward. Which Admin API call does that?**

No call does that. The IP allowlist endpoints of the Admin API (in beta) work on the contents of the list only, and they have no way to enable or disable the allowlist. Turning it on or off is done in settings by a person who manages the allowlist, such as an admin or owner.

What your script can change is the list of ranges itself. It is the very same list shown on the settings page in the Claude Console or claude.ai, so there is no separate API copy to keep in sync. A range written through the API is a change to the list your admins see there.